**Reference card: environment variables and client options for Claude Platform on AWS**

SDK clients for Claude Platform on AWS take much of their configuration from the environment. The variables answer three questions.

*Which workspace and region?* `ANTHROPIC_AWS_WORKSPACE_ID` holds the workspace ID, and `AWS_REGION` holds that workspace's AWS region. Clients pick up both automatically. Every AWS commercial region is supported.

```bash
export ANTHROPIC_AWS_WORKSPACE_ID='wrkspc_01AbCdEf23GhIj'
export AWS_REGION='us-west-2'
```

*Which AWS credentials, when signing requests with Signature Version 4 (SigV4)?* Credentials are configured with a method that the SDK supports. In the AWS default credential provider chain, the variable-based options are `AWS_ACCESS_KEY_ID`, `AWS_SECRET_ACCESS_KEY` and `AWS_SESSION_TOKEN`, or `AWS_WEB_IDENTITY_TOKEN_FILE` with `AWS_ROLE_ARN` for web identity (IRSA and GitHub Actions). The chain also covers `~/.aws/credentials`, `~/.aws/config` with SSO and `credential_process`, ECS container credentials, and the EC2 instance metadata service (IMDS). The command `aws sts get-caller-identity` checks that the credentials work.

*Which API key, when not using SigV4?* `ANTHROPIC_AWS_API_KEY` supplies it.

The region and the API key can instead be passed when the client is created. Their names differ by language:

| SDK language | Region option | API key option |
| --- | --- | --- |
| Python | `aws_region` | `api_key` |
| TypeScript | `awsRegion` | `apiKey` |
| PHP | `awsRegion` | `apiKey` |
| Go | `AWSRegion` | `APIKey` |
| Java | `.region()` | `.apiKey()` |
| C# | `AwsClientOptions.AwsRegion` | `AwsClientOptions.ApiKey` |
| Rust | `.region()` | `Auth::ApiKey` |